**On-call runbook: recipe generator on Claude Platform on AWS**

Use this when the alert for failed or incomplete generations fires. The service calls Claude through the `AnthropicAWS` client.

**Step 1. Identify the HTTP error code.** Look it up at `https://platform.claude.com/docs/en/api/errors.md`, which gives the meaning of each Claude API error code and guidance on retrying. Follow that guidance before rerunning anything by hand.

**Step 2. If the code points to throttling, compare traffic with our limits.** Limits are set out by tier and by model at `https://platform.claude.com/docs/en/api/rate-limits.md`, so note which model the failing requests named.

**Step 3. If the code points to authentication, review the client setup.** The guide at `https://platform.claude.com/docs/en/build-with-claude/claude-platform-on-aws.md` covers SigV4 authentication, short-term API keys and credential precedence, meaning the order in which credentials are chosen when several are present. It also states the `workspace_id` and region requirements. Compare each of these with the deployed configuration.

**Step 4. If one capability fails while others work, read the IAM policy.** Each API capability on Claude Platform on AWS requires certain IAM actions, and the policy has to grant them. Action names, resource ARNs and example policies are at `https://platform.claude.com/docs/en/api/claude-platform-on-aws-iam-actions.md`.

**Step 5. If the call succeeded but the recipe is incomplete, inspect the response.** The Create a Message reference, `https://platform.claude.com/docs/en/api/messages/create.md`, defines the response fields, the stop reasons and the streaming event types. Record the stop reason in the incident log.

**Step 6. If the alert followed a change of API version,** open `https://platform.claude.com/docs/en/api/versioning.md`, which gives the URL of each version's migration guide, and attach the relevant guide to the incident.